# Decision guide: webhook event or scheduled check for Enterprise Frontier Safeguards status

A platform offering Enterprise Frontier Safeguards (EFS) on Claude Platform can learn about a customer's status from the `programs.efs` field on their user profile and from the `user_profile.program_status_updated` webhook event. The event covers some changes and misses others. For the ones it misses, the platform needs a scheduled check, which means retrieving profiles periodically.

| Change | How you find out |
|---|---|
| Anthropic approves the customer | Event |
| Anthropic withdraws approval | Event |
| A feature becomes `inactive` | Event |
| You end EFS for the customer | Event |
| Status becomes `pending` because you marked the customer | Scheduled check |
| A user profile without EFS approval is declined | Scheduled check |
| The change happens before you register the webhook endpoint, or while it's disabled | Scheduled check |
| The last delivery retry for the change fails | Scheduled check |
| The user profile is deleted | Scheduled check |

The four event rows are examples of when Anthropic sends the event, which only signals that the status might have changed.

**Can the scheduled check use the list of user profiles?** Not to read status. Listing returns `programs.efs` as `null`, so the job calls `GET /v1/user_profiles/{id}` once per customer.

**Can it skip profiles whose `updated_at` hasn't moved?** No. EFS status can change without that timestamp changing, so such a filter would drop customers who need rechecking.